When an operations team needs to judge a vendor, including whether to renew, it can start from a vendor name, contract details or an uploaded proposal. From that input, Anthropic's Operations plugin (in the GitHub repository anthropics/knowledge-work-plugins) returns a structured evaluation with cost analysis, risk flags and a recommendation. The workflow spans cost analysis, risk assessment, contract summary and renewal recommendation, and the slash command that starts it is `/vendor-review`.